Half the services behind an insurance-quote assistant kept charging customers after an identity swap, while the other half stopped. The developer wants to know what separates them.

In Linked billing, a beta feature of the Claude API, the app's operator service account is the one non-human account allowed to bill linked customers. Once a different account is selected as operator, the result depends on how a request authenticates:

* Requests with a customer access token that the back end already holds stop billing customers shortly after the change.
* Requests made as the earlier service account also stop billing shortly after.
* Requests made as the new operator service account can still bill linked customers.

The last case has an exception. If operator-only authentication is turned off, only customers' own access tokens can bill, so the new account's own credential can't bill either.